**Q: No ingress yet. Can I still try the `ant` CLI against a fresh Kubernetes install of self-hosted Claude Managed Agents?**

Yes. Forward the server's port in one terminal:

```bash
kubectl -n cma-server port-forward --address 127.0.0.1 svc/cma-server 8400:8400
```

If this fails because another program holds the port, free it and rerun the command before going on. That program could read the keys you send there.

In a second terminal, set the URL (`127.0.0.1`, not `localhost`) and read the server API key from its Secret:

```bash
export ANTHROPIC_BASE_URL=http://127.0.0.1:8400
export ANTHROPIC_API_KEY=$(kubectl -n cma-server get secret cma-server-keys -o jsonpath='{.data.CMA_SERVER__API_KEY}' | base64 -d)
```

These are a new install's names. They differ if your server values file has `earlierNames: true`.